After signing in to an organization from Claude Code, a developer may find that MCP servers they configured personally, or that their project configured, are being ignored. An admin who saved connector settings for Claude Desktop should expect this, because Claude Code follows some of the same Enterprise Admin Console fields. One field that produces it is **Allowed plugin MCP servers** on the **Connectors** page, and the effect starts whenever that field has been filled in.